Beside each token in his notes file, the developer of a ski resort's snow report bot writes two reminders: which service the token opens and when it stops working. He would rather have those details stored with the token itself.

A Claude Managed Agents vault, which stores credentials for MCP servers, has a field for each. In a credential of type `"mcp_oauth"`, `mcp_server_url` names the MCP server (the agent's tool server) that the credential is for. `expires_at` records the access token's expiry as a timestamp. For Slack, these lines appear in the `auth` hash:

```ruby
type: "mcp_oauth",
mcp_server_url: "https://mcp.slack.com/mcp",
access_token: "xoxp-...",
expires_at: "2026-04-15T00:00:00Z",
```

In the Ruby SDK that hash is passed as `auth:` to `client.beta.vaults.credentials.create`. The Slack address `https://slack.com/api/oauth.v2.access` is a different value, the `token_endpoint`, and it goes in the nested `refresh` hash.